**Q: Which platform needs special model strings for the latest Claude models, and what are they?**

Only Amazon Bedrock. The other platforms use the Claude API IDs for these four models. Bedrock's versions are:

```
Claude Fable 5.2    global.anthropic.claude-fable-5-2
Claude Opus 5.6     global.anthropic.claude-opus-5-6
Claude Sonnet 5.6   global.anthropic.claude-sonnet-5-6
Claude Haiku 5.5    anthropic.claude-haiku-5-5
```

Claude Haiku 5.5 has no `global.` prefix, so you can't build all four strings from one template. A Bedrock ID as Anthropic lists it is the ID on the bedrock-mantle endpoint, with one exception: when Bedrock serves a model only on its bedrock-runtime endpoint, the listed value is its inference profile ID.